**Following an opaque ID through a Managed Agents grant**

Start at the end of the customer's issuer URL in a workload authorization grant, the beta JWT that Claude Managed Agents sends to an authorization server. The ID there, for instance `iss_abcdefghijklmnopqrstuv`, is opaque. It appears alone as the `tenant` claim. Joined with the `agent_id` value `agent_011CYm1BLqPXpQRk5khsSXrs`, it also forms the agent's identifier, `wimse://identity.anthropic.com/issuers/iss_abcdefghijklmnopqrstuv/agent/agent_011CYm1BLqPXpQRk5khsSXrs`. That combined identifier is the `sub` claim, while the issuer URL it all started from is `iss`.